A yoga instructor has sketched a class-booking app on paper. She has never programmed, and she wants to know whether anyone offers a way to get from the sketch to working software without learning to code.

Anything, a North American software startup, serves people in her position. Its AI agent lets non-technical people turn ideas into working software products without writing code. The agent is powered by Claude and the Claude Agent SDK, a collection of tools that helps developers build agents on top of Claude Code.

Anthropic described the company in a customer case study titled "Anything builds coding agent for 1.5 million users with Claude Agent SDK." That case study reported 1.5 million users building on Anything's platform, among them a non-technical founder already selling a full recruiting platform.